Pagination on the Compliance API's remote session messages endpoint, used by Claude Enterprise organizations to read cloud session transcripts, follows the `page` and `next_page` scheme of the remote session list endpoint. `limit` defaults to 100 messages and goes up to 1,000. A response that reaches its size limit ends the page early, so only a `null` `next_page` marks the end of the transcript. This request asks for the largest page:

```bash
curl --fail-with-body -sS -G \
  "https://api.anthropic.com/v1/compliance/apps/sessions/remote/cse_01WpQrStUvXyZaBcDeFgHjK6/messages" \
  -H "x-api-key: $ANTHROPIC_COMPLIANCE_ACCESS_KEY" \
  -H "anthropic-version: 2026-10-21" \
  --data-urlencode "limit=1000"
```